An admin who wants staff accounts in Claude to be created at each person's first sign-in is looking for just-in-time (JIT) provisioning. That need doesn't force a choice between plans, because Team has it and so does Enterprise. The same holds for an organization that wants domain verification or single sign-on (SSO): Claude offers each on the Team plan as well as the Enterprise plan.